**Q: If I just tell Claude "make me a promo video" with the QuickDesign skill loaded, how does it decide whether someone talks in it?**

It asks you. The `quickdesign` skill in the anthropics/claude-plugins-community repository, which teaches Claude to generate media through the QuickDesign CLI, forbids choosing silently between a spoken clip and a silent one. Requests such as "UGC video", "promo video" or "ad video" count as ambiguous, since either format is legitimate. Claude calls the `AskUserQuestion` tool, which presents structured choices, with two options: a spoken version accompanied by a draft hook of 4-8 words, or a silent version with overlay text added in post. Claude also recommends whichever of the two fits your brief better.